Three.js is a JavaScript library for rendering 3D graphics in the browser. The Claude marketplace listing for the Three.js 3D Viewer plugin calls the library popular and names it as the technology that powers the plugin. That plugin is a demo interactive 3D viewer, and it uses Three.js to render its 3D scenes and models.